A software company is sued by a former distributor, and the company's litigation manager learns that the distributor behaved dishonestly in the very transaction it is suing over. She asks whether that misconduct can be raised as a defense. In Anthropic's claude-for-legal repository, the claim-chart skill of the litigation-legal plugin includes an element template for unclean hands, labeled an equitable defense. It lists three baseline elements: inequitable or wrongful conduct by the plaintiff; conduct directly related to the subject of the claim; and prejudice to the defendant. Under the second element, unrelated bad behavior by the distributor would not fit the template. Since the party raising a defense generally must prove its elements, the company gathers evidence for all three, and it checks the baseline against the controlling pattern jury instruction or statute.